**With Worktree enabled in the Claude Desktop Code tab, I assumed my local MCP servers would launch inside the worktree. Mine seems to be reading the main checkout. Is that a bug?**

That is the expected behavior. When **Worktree** is on, stdio MCP servers from `.mcp.json`, `~/.claude.json`, and plugins start in the main checkout, even though the session itself runs in an isolated Git worktree.

There are exceptions: some of these sessions start the servers in the worktree instead, one example being an SSH session opened on a subfolder of the repository. In either case, each server's `CLAUDE_PROJECT_DIR` variable points at the folder that server starts in, so its value tells you which location applies.